"Potentially Related", in the five-category example scale of the NIH/FDA protocol template used by the clinical-trial-protocol skill in Anthropic's anthropics/healthcare repository, describes an adverse event with some evidence of a causal relationship, for example onset within a reasonable time after administration of the trial medication. Other factors, such as the participant's clinical condition or other concomitant events, may have contributed. The template adds that an event rated only "possibly related" soon after discovery can be flagged as requiring more information and later upgraded to "probably related" or "definitely related", as appropriate.